**Shortcuts that still fire while typing in a Claude Code dialog**

*When my cursor is in a text field in a Claude Code dialog or panel, are all keybindings switched off?*

No. Plain printable keys go to the field, but three groups of keys keep running their bindings while it has focus:

- Keys that produce no character, such as Enter, Escape, Tab and the arrows.
- Anything pressed together with Ctrl, Alt or Cmd.
- The second keystroke of a chord that has already begun. A chord is a sequence of keystrokes written with spaces between them, like `ctrl+k ctrl+s`.

So if you want a shortcut from `~/.claude/keybindings.json` to work from a field such as the `Other` answer to Claude's question, avoid a bare letter, digit or Space.